Finding out why a build failed in VS Code no longer requires copying terminal output into a prompt for Claude. Anthropic announced this ability for its VS Code extension on December 13, 2026, noting that it is unavailable in some setups, such as third-party providers or when telemetry is off. The Claude changelog entry that introduced it carries the heading "Ask about your VS Code terminal."